**Which requests can be deferred?**

Owen maintains an in-house Model Context Protocol (MCP) library and is deciding how to structure its polling code. Should it live inside the tool-calling function, or sit in a layer that any request could use?

In SEP-2663 (created 2026-04-27), which defines the MCP Tasks extension, `tools/call` is the only method that supports task-augmented execution, meaning the server may answer it with a task handle for the client to poll. The proposal adds that tasks may be extended to other request types later, and that implementations SHOULD be designed to accommodate additional request types in future revisions.

Owen therefore enables tasks for `tools/call` alone but keeps the polling logic in a reusable layer that isn't tied to tool results. Because SEP-2663 is a Final historical record, the current MCP specification decides which methods are supported today.